**Two checks before adding automatic caching to a marked-up prompt**

Two questions decide whether a Claude API request that already has block-level cache markers can also let the platform place a breakpoint. Are all 4 breakpoint slots filled by those markers? Does the last block carry a marker with a different cache lifetime (TTL) than the request-level setting? A yes to either produces a 400. Otherwise the two styles compose, on models and platforms where automatic caching exists: explicit `cache_control` markers on blocks work together with the top-level `cache_control` field.